Claude Cowork and Claude for Excel are the two tools that Alice Fong, of Anthropic's corporate finance and strategy team, runs in parallel. Each has its own job in her work. Claude Cowork helps her write and synthesize information in a document or a deck. Claude for Excel is what she uses to edit with Claude directly inside the financial model.